**We're building a tool that sets up polls for our Zoom webinars and pulls the results afterwards. Which granular scopes go with those endpoints?**

According to the Zoom plugin's granular OAuth scopes reference in Anthropic's knowledge-work-plugins repository, creating a webinar's poll uses `webinar:write:poll`, getting a poll uses `webinar:read:poll`, updating a poll uses `webinar:update:poll`, and listing a webinar's polls uses `webinar:read:list_polls`. All four come with `:admin` and `:master` variants.

Results from finished webinars fall under a separate endpoint, "List past webinar poll results". It takes `webinar:read:list_past_polls` or `webinar:read:list_past_polls:admin`. Unlike those four poll endpoints, it has no `:master` variant listed in the reference.